**Q: NetSuite SuiteSkills for Claude is just a finance skill, right?**

No, finance is only one part of it. The Claude marketplace listing for the NetSuite SuiteSkills plugin shows five included skills:

- `netsuite-suiteskills-customers-sales`, for Customers & Sales
- `netsuite-suiteskills-finance`, for Finance and Accounting
- `netsuite-suiteskills-onboarding`, for orientation to SuiteSkills or a connected NetSuite
- `netsuite-suiteskills-operations`, for Inventory and Operations
- `netsuite-suiteskills-workforce`, for Workforce

All five names start with `netsuite-suiteskills-` and end with the area that the skill serves. Four of the skills correspond to business areas, and the onboarding skill is for users who want to know where to start.